**How do I get a Claude agent to run every night without my own scheduler?**

*I have a triage agent on Claude Managed Agents. Right now a cron job on my server creates a session at midnight. Is there something built in?*

Yes, a scheduled deployment does this. It is a beta Managed Agents feature that runs an agent on a recurring cron schedule, and every time the schedule fires it creates a session autonomously, so your server doesn't have to start anything. The feature suits work with a predictable cadence. Nightly triage like yours is a typical case, as are weekly compliance scans and hourly monitors. You define the agent and the schedule in the deployment, and each firing gets its own session.